Claude for Teams and Claude for Enterprise are the plans that provide the best experience for organizations using Claude Code. A team member on either plan gets access to two products: Claude Code and Claude on the web. The organization, for its part, gets centralized billing and team management across its members.